During design workshops at an architecture practice, one partner often presents a screen and a whiteboard at once. The developer maintaining their Windows meeting app finds that the second presentation confuses her code, which remembers only who is presenting.

With the Zoom Video SDK for Windows, a user can have several active shares at the same time, and each one is represented by its own `IZoomVideoSDKShareAction`, the share action. The Zoom plugin's screen share guide names not tracking by ShareAction as the cause of multiple shares not being handled. The solution is a map keyed by `IZoomVideoSDKShareAction*`:

```cpp
std::map<IZoomVideoSDKShareAction*, bool> subscribedShares_;

// Subscribe
subscribedShares_[pShareAction] = true;
```

Each simultaneous share then gets its own entry, and the same map later tells her which subscriptions to clean up.